A backend engineer has agreed to write the handler that lets a Claude agent read and edit its own notes, and he needs to know which operations to support.

The Claude memory tool (`memory_20250818`, described as beta in the May 22, 2025 Claude Cookbook tutorial for Claude Sonnet 4.6) has six commands, and since the tool is client-side, his application executes each one:

- `view` shows directory or file contents and takes `path`.
- `create` creates or overwrites a file and takes `path` and `file_text`.
- `str_replace` replaces text in a file and takes `path`, `old_str` and `new_str`.
- `insert` inserts text at a line number and takes `path`, `insert_line` and `insert_text`.
- `delete` deletes a file or directory and takes `path`.
- `rename` renames or moves a file and takes `old_path` and `new_path`.

A call from Claude looks like this:

```json
{"command": "create", "path": "/memories/notes.md", "file_text": "..."}
```

His handler must validate every path to block directory traversal.